A developer at a regional health insurer has been asked to find ready-made agent definitions she can copy into her team's backend this week. She opens Anthropic's anthropics/healthcare GitHub repository, home of the Claude for Healthcare plugin, and spots a folder called `managed-agents/`.

She will not find any templates there. The directory is a placeholder, set aside for `agent.yaml` templates that target the Managed Agents API at `/v1/agents`. Its README closes with the words "Nothing here yet."

What the repository does ship is the plugin itself, with skills such as `prior-auth` and `fraud-detection`. To use those, she installs the plugin:

```bash
/plugin marketplace add anthropics/healthcare
/plugin install healthcare@healthcare
```